# Worked example: a research agent with a 180,000-token compaction trigger

The Claude Cookbook (published March 20, 2026) ran a research agent that reads eight long review files in two batches. The run used the Claude API's native compaction, the `compact_20260112` context edit, which replaces the earlier conversation with a summary. In the Python below, `run_research_session` is the example's own agent-loop helper, not an API method, and `RESEARCH_TASK` is the task given to the agent.

```python
COMPACTION_TRIGGER = 180_000
compaction_run = run_research_session(
    RESEARCH_TASK,
    betas=["compact-2026-01-12"],
    context_management={
        "edits": [
            {
                "type": "compact_20260112",
                "trigger": {"type": "input_tokens", "value": COMPACTION_TRIGGER},
            }
        ]
    },
    max_turns=12,
    label="compaction",
)
```

Compaction appears as one entry in the `edits` list of `context_management`, with an `input_tokens` trigger, and the feature is in beta, hence `betas=["compact-2026-01-12"]`. The value 180,000 was picked to sit above the roughly 165K tokens of the first batch.

The logged context sizes were:

| Turn | Context tokens | Event |
|---|---|---|
| 1 | 1,129 | First four files read |
| 2 | 166,103 | A finding recorded |
| 3 | 169,164 | Second four files read |
| 4 | Not printed | Compaction, with a summary of about 2,783 tokens |
| 5 | 5,635 | Agent continued from the summary |

Through the first batch, the run tracked a baseline run that had no context management, because context stayed under the trigger. The second batch carried it over 180,000 tokens, and the summary took the place of the prior turns. A trigger therefore marks the point where compaction starts, and until then the full history stays in the context window.